**Q: Claude Tag reacted to my message, but there's no Stop button or progress thing in the thread. Did it miss me? Should I repost?**

It didn't miss you, so there's no reason to repost. The emoji reaction shows that Claude Tag picked your message up. A reaction with no indicator means Claude is either still deciding what to do or answering directly in the thread.

The working indicator with the **Stop** button appears at the bottom of the thread once a working session starts. Claude starts a working session when a request needs investigation, tools, or a longer exchange, so a question it answers directly in the thread can show just the reaction and then the reply.